**Q: I'm reviewing agent permissions. What exactly can `documents-reader-mcp` call in the Claude for Healthcare contracts skill?**

This reader agent processes untrusted contract text, so it is granted exactly five engine tools. Its only writes are `find` and `coverage`, and it also has `doc_search`, `doc_text` and `shard_prompt`. It has no `sql`, no `write`, no `drop`, and neither of the two tools that accept a directory. The enumerated allowlist replaced an earlier wildcard that granted all of them. One condition applies: the restriction holds only when the plugin's own reader agents spawn. A general agent would carry none of these limits, so the sweep instructions refuse to substitute one if the readers are missing.